**Q: I just created a Zoom user through the API. How am I supposed to wait until they're active before scheduling a meeting for them?**

A: The Zoom plugin for Claude (`partner-built/zoom-plugin` in Anthropic's knowledge-work-plugins repository) handles this in Step 2 of its "User and Meeting Creation Chain" use case, "Wait for User Activation". That step sits between creating the user and creating the meeting, and it shows two approaches. Option A is polling, labelled "Simple": you fetch the user repeatedly until its status is `active`. Option B is a webhook, labelled "Production recommended": your server waits for Zoom to send a `user.activated` event for that user. Of the two, the webhook is the one the plugin recommends for production.